**What outside things does the Field monitor deployment reference?** I'm moving the quickstart into another folder of our repo and want to know what has to travel with it.

Two references in this Claude Managed Agents deployment are relative file paths, and a third list is empty:

```yaml
agent: "./agent.md"
environment_id: "./environment.yaml"
vault_ids: []
```

`agent` points at `./agent.md`, the agent definition that holds Field monitor's frontmatter and prompt. `environment_id` points at `./environment.yaml`; despite the `_id` in the key's name, the quickstart gives it a path. `vault_ids` is `[]`, so the deployment lists no vaults. Take `agent.md` and `environment.yaml` along with the deployment YAML so that the two paths still name real files.